**How to Guard an Express Route with `requireScopes`**

The Authorization Patterns reference in the Zoom plugin for Claude (repository anthropics/knowledge-work-plugins) shows an example Express.js middleware factory for a developer's own backend. `requireScopes(requiredScopes)` takes an array of OAuth scope names and returns middleware for one route.

**1. Read the token.** The middleware removes the `Bearer ` prefix from the authorization header:

```javascript
const token = req.headers.authorization?.replace('Bearer ', '');
```

With no token, it answers 401 with error `unauthorized`.

**2. Compare scopes.** A helper, `getTokenInfo`, supplies the token's `scope`, a space-separated string. The middleware splits it and keeps any required scope that is absent:

```javascript
const tokenInfo = await getTokenInfo(token);
const tokenScopes = tokenInfo.scope.split(' ');
const missingScopes = requiredScopes.filter(
  scope => !tokenScopes.includes(scope)
);
```

**3. Reject or continue.** Missing scopes produce a 403 with error `insufficient_scope` and the fields `required_scopes`, `missing_scopes` and `your_scopes`. When nothing is missing, the token details are stored for later handlers:

```javascript
req.zoomToken = tokenInfo;
req.zoomScopes = tokenScopes;
next();
```

**4. Handle lookup failures.** A lookup that fails with a 401, meaning an invalid or expired token, is reported as 401 `invalid_token`. Every other error is passed to `next(error)`.

**5. Attach it route by route.** Each route names its own scopes:

```javascript
app.get('/api/meetings/:id',
  requireScopes(['meeting:read']),
  async (req, res) => {
    const meeting = await getMeeting(req.params.id, req.headers.authorization);
    res.json(meeting);
  }
);
```

A route can demand several scopes at once. The example `POST /api/users/:id/meetings` route uses `requireScopes(['user:read', 'meeting:write'])`.